**Where a background, a tilt, or a font size can go**

A background, border, shadow, or padding (the box properties) can be set on your messages, on Claude's reply text blocks, and on tool call rows when a Claude Code mod styles the Desktop app's Code tab. Those are the `UserMessage`, `AssistantMessage`, and `ToolUse` keys of the `style` object given to `$.theme.set`. A tilt with `rotate` works only on the first two. The full set of text properties works on `Text`, `Heading`, `UserMessage`, and `AssistantMessage`, while `ToolUse` gets just `color` and `fontFamily`. Styling requires Claude Code v2.1.329 or later.